**Q: My teammate's `/` menu in Claude Code has a built-in command that mine doesn't. Surely the menu shows everything, so is my install broken?**

Probably not, because the `/` menu was never meant to look identical for everyone. Some of Claude Code's built-in commands depend on the platform you run it on or the plan you have, so two people can see different sets.

There is a second case to know about. A few commands are available but hidden from the `/` menu by design. A missing menu row therefore doesn't prove that a command is unavailable to you. Those hidden commands still run when you type out their full name, as long as the command starts your message.